When Go code needs Claude's whole response from a streaming request, the result ends up in `message.Content`. Getting there with the Anthropic Go SDK takes an empty `anthropic.Message{}` declared before the event loop and two error checks: one per event and one on `stream.Err()` at the end. The per-event call that fills in the message is `message.Accumulate(stream.Current())`.

```go
stream := client.Messages.NewStreaming(ctx, params)
defer stream.Close()

message := anthropic.Message{}
for stream.Next() {
    if err := message.Accumulate(stream.Current()); err != nil {
        log.Fatal(err)
    }
}
if err := stream.Err(); err != nil {
    log.Fatal(err)
}
fmt.Println(message.Content)
```